The developer of a chess-coaching site has registered each player with the Claude API through `client.userProfiles.create(...)` and stored the identifier that came back. Now a player asks about an opening, and she can't decide what to attach to the request: the site's own account number, the player's handle, or the stored value.

The stored value is the right one. In the Claude API TypeScript SDK, `client.messages.create` has a `user_profile_id` parameter, and it expects the profile id that the user profiles API returned:

```typescript
// profileId: the id returned by client.userProfiles.create(...)
const response = await client.messages.create({
  model: "claude-opus-5-6",
  max_tokens: 16000,
  user_profile_id: profileId,
  messages: [{ role: "user", content: "When should I play the Sicilian?" }],
});
```

User profiles are a non-beta feature, reached at `client.userProfiles`, and the id travels on the regular `client.messages.create` call.